**Why can't I assign Workspace Billing to our accountant on Claude Platform? And why does our org admin appear to have access to workspaces nobody added him to?**

Both come down to inheritance from organization roles. Workspace Billing cannot be assigned manually. A person gets it by holding the organization billing role, which automatically gives Workspace Billing access to all workspaces, so that organization role is what your accountant needs.

Organization admins inherit in the same way, automatically receiving Workspace Admin access to every workspace, which explains what you saw. Members with the organization user or developer role inherit nothing of the kind, and they must be explicitly added to each workspace.